Hive scales at a beekeeping co-op go offline now and then. The weight lookup raises an exception, the developer logs it and moves on, and the agent's request stays open indefinitely.

A custom tool call (one that your own code executes) in Claude Managed Agents waits until it has an answer, so a failure needs a `user.custom_tool_result` too. In a Python client for a session created with `async_tools={"type": "enabled"}`, catch the exception, describe it in text and set `is_error` to True. The agent reads that text. If the function returns nothing, send "(no output)".

```python
try:
    text, is_error = run_custom_tool(call) or "(no output)", False
except Exception as error:
    text, is_error = f"{call.name} failed: {error}", True
reply = {
    "type": "user.custom_tool_result",
    "custom_tool_use_id": call.id,
    "content": [{"type": "text", "text": text}],
    "is_error": is_error,
}
client.with_options(max_retries=100).beta.sessions.events.send(session.id, events=[reply])
```

`run_custom_tool` stands for the co-op's own code, which returns text.